**Q: How does crm-autopilot check whether the people in a meeting are attached to a Salesforce opportunity? I can't find a column for it.**

There is no such column. `OpportunityContactRoles` is a child object of the Opportunity in Salesforce, so it has to be read with a subquery nested inside the Opportunity query:

```sql
SELECT Id, (SELECT ContactId, Role FROM OpportunityContactRoles) FROM Opportunity WHERE Id = ...
```

The inner query returns the `ContactId` and `Role` of each contact role on that opportunity. The `crm-autopilot` skill in Anthropic's small-business plugin uses this read to check whether the participants in an email or a meeting are on the opportunity.